Which Claude Fable models are listed for classifier refusals on all three AWS routes? Classifier refusals are Messages API responses in which a safety classifier has declined the request, and the three routes are Claude Platform on AWS, Amazon Bedrock (bedrock-runtime) and Amazon Bedrock. The answer is Claude Fable 5 and Claude Fable 5.1. Outside AWS, the pair is also listed on Claude Models on Google Cloud and on Microsoft Foundry (hosted on Anthropic), which leaves Microsoft Foundry (hosted on Azure) as the single platform without them.